**Why approving every action can backfire**

When people have to confirm each thing Claude does, they may start clicking approve without looking at what they are approving. An organization moving from Claude Enterprise to Claude Desktop on 3P (Claude Desktop on a third-party provider such as Microsoft Foundry or Amazon Bedrock) should account for this by deciding which actions actually warrant a prompt. That decision is made through the permission modes users get. Admins and their security team agree before rollout on how to handle bypass permissions mode, whether to keep Auto mode, and which tools must always ask.